**GoCardless plugin for Claude: how many tools, and what are they called?**

Two. The GoCardless plugin's listing in the Claude marketplace on claude.com shows these tool names under its Tools heading:

```
integrate_with_gocardless
read_gocardless_resource
```

Both names are written in lowercase with underscores between the words. `integrate_with_gocardless` and `read_gocardless_resource` belong to a plugin whose purpose is building GoCardless payment API integrations, and which the listing describes as offering context-aware guidance for that work directly from Claude.